**My create request on a Claude message thread succeeded. That means the turn is safely stored, correct?**

A successful response doesn't tell you that. With message threads, the Messages API beta behind the `message-threads-2026-08-12` header, no response to a create or continue request reports whether the API stored the turn. You learn about a problem only on the next continue request, which returns a 404 with the code `thread_not_found`.

Threads aren't durable storage, so your application has to remain the source of truth. Save every message on your side, Claude's replies included, and build the replay path on day one: a new create request containing the full conversation, `system` and `tools`, after which you continue from the new response `id`.